# How policy reaches Claude Desktop's embedded sessions

Each Claude Desktop tab is backed by an embedded Claude Code session, and with a Claude apps gateway in place, Claude Desktop routes that session's model requests through the gateway and hands the session a policy. Three parts are derived from the matched gateway policy's `cli` or `code` block: which models are allowed, which tools are disabled, and the egress allowlist. The `desktop` overlay is included too. Claude Desktop gets all of it from the gateway's `/user/bootstrap` path.